**Q: Setting up secrets for our Linked billing back end. It checks links, unlinks customers, and pulls usage. Is one credential enough?**

You need two. The status check (`GET /v1/user_profiles/{id}`) and the unlink endpoint (`POST /v1/user_profiles/{id}/unlink`) accept your app's operator service account, using a Workload Identity Federation access token whose federation rule grants `workspace:developer`. That scope is the default. Usage comes from the Usage and Cost Analytics API, which takes an Admin API credential instead, such as an Admin API key or an OAuth access token with the `org:admin` scope. Provision both and route each call to the matching one. Linked billing belongs to Claude Platform OAuth, a Beta Service, so its endpoints, parameters, and behavior can change during the beta.